**Q: A colleague told me to set up a "routine" so Claude Code audits our dependencies every week. What should I actually be looking for?**

Routines are now called Cloud scheduled tasks. They are one of the two best options for running Claude on a recurring schedule in Claude Code; the other is Desktop scheduled tasks. Cloud scheduled tasks run in the cloud, so they keep going when your computer is off, and they can also trigger on API calls or GitHub events. You create them from the web, the Desktop app, or with `/schedule` in the CLI. Desktop scheduled tasks run on your own machine, with direct access to your local files and tools. For a weekly audit, pick whichever location suits the job.